**Decision guide: what is required and what is optional in webhook-demo.md**

The file webhook-demo.md defines the demo agent for the webhook-started self-hosted sandbox examples in Anthropic's claude-quickstarts repository. Its frontmatter holds the configuration, and the text below holds the system prompt. Before editing, it helps to know the status of each part.

**Can the toolset change?** It cannot. The `tools` list is required to contain `type: agent_toolset_20260401`, since the SDK runners and `ant beta:worker run` serve that toolset from inside the sandbox. With a server-default toolset, some tools do not belong to the runner, and the session stalls waiting on them.

**Can the metadata go?** Both keys are safe to remove. `anthropic_cookbook: claude-quickstarts/self-hosted-sandboxes` tells Anthropic which quickstart the agent came from. `anthropic_quickstart: self-hosted-sandboxes/webhook-demo` names the example within that quickstart.

**What identifies the agent?** As shipped, its name is "Self-hosted sandbox demo (webhook providers)", its model is claude-opus-5-5, and its description reads "A general assistant whose tools run in a sandbox you host on a cloud provider".

**What should be understood before rewriting the prompt?** One instruction exists because some hosts provide no shell. It tells the model that, if bash reports that it is not available, the work should be done with read, write, edit, glob and grep.

**How does an edit take effect?** After changing the frontmatter or the prompt text, run this from the webhook-demo directory:

```sh
ant apply .
```

The result is a new version of the same agent, because the file claude-lock.json remembers which resources the files became.